# Troubleshooting: the narration panel went quiet after a switch to Claude Opus 5.6

**What you see.** An agent built on the Messages API still calls tools and finishes tasks on Claude Opus 5.6. Requests succeed, yet the interface shows only brief remarks between tool calls. Longer narration or reasoning summaries are missing.

**Why it happens.** Claude Opus 5.6 leaves `thinking` blocks empty by default. Two things are hidden as a result: the model's reasoning, and its progress updates, meaning text between tool calls that exceeds a sentence or two. Shorter text is still delivered in `text` blocks, which explains the remarks that survive.

What goes missing depends on the model you came from:

| Previous model | What it returned |
|---|---|
| Claude Opus 5, 4.8, 4.7, 4.6, 4.5, 4.1, Claude Sonnet 5 | All text between tool calls, in `text` blocks |
| Claude Sonnet 5.5 with `between_tools` | A summary in each progress update |
| Claude Opus 4.6, 4.5, 4.1 with thinking on | Also a summary of the reasoning, by default |

**Fix.** Set the `display` field of `thinking`. This Python value asks for summaries of both progress updates and reasoning, which come back mixed together:

```python
thinking = {
    "type": "adaptive",
    "display": "summarized",
}
```

Next, update the renderer. Walk through the response content in order and show every `text` block along with every `thinking` block that isn't empty. A renderer that reads only `text` blocks will still miss the summaries.

**Caution.** The summaries differ from what Claude Opus 5.6 originally wrote, so limit them to display.